A freelance consultant maintains Zoom meeting pages for several clients. Some control their servers and others use static hosts, so he wants one overview of how to unlock the advanced video features on each.

Those features need SharedArrayBuffer, a web API for shared memory in JavaScript, which in turn requires cross-origin isolation. The Meeting SDK Web reference in the Zoom plugin (Anthropic's knowledge-work-plugins repository) compares five methods:

| Method | Type | Custom headers | Best for |
|---|---|---|---|
| Cross-Origin Isolation | Permanent | Yes | Production |
| Credentialless headers | Permanent | Yes | Production with third-party content |
| Document-Isolation-Policy | Permanent | Yes | Chrome/Edge 137+ with iframes |
| Service workers | Permanent | No | GitHub Pages, static hosts |
| Chrome Origin Trials | Temporary | No | Testing only (renew every 3 months) |

Clients without header control get the service worker, since it is the only permanent method that needs no custom headers.